To link colleagues to the post in which Anthropic introduced Claude Sonnet 5.6, look on anthropic.com rather than platform.claude.com, where the model's developer guides are hosted. The address is https://www.anthropic.com/claude-opus-5-6-and-sonnet-5-6. That page is the launch post, labeled "Announcement" among the resources for Claude Sonnet 5.6, the model whose release date was December 21, 2026.